**What does `@builtin` mean on a Claude Code plugin, and can I disable all of those?**

A plugin id has the form `<name>@<origin>`, and the `builtin` origin marks a plugin that is built into Claude Code, as opposed to one installed from a marketplace, loaded for one session, saved in a skills directory, or synced from a claude.ai account. To enable or disable one, open `/plugin` in a session. You can't disable every one of them, though: certain built-in plugins can't be turned off, and the built-in guard is one example. The word `builtin` is also reserved, so a marketplace can't take it as a name.